**Runbook: refreshing stored token counts after a move to Claude Fable 5.2**

*Situation.* An application keeps a table of input token counts for its PDF prompts. The values were measured on a model released before Claude Opus 4.7, and the application is migrating to Claude Fable 5.2.

*Risk.* Usage and billing on Claude Fable 5.2 reflect the tokenizer introduced with Claude Opus 4.7. The stored values should not be used to estimate costs or to judge context window fit on the new model.

*Procedure.* Recount every prompt through the Claude token counting endpoint with the target model ID. In the Python SDK, each PDF is encoded as base64 and sent as a `document` block next to its `text` instruction:

```python
import base64
import anthropic

client = anthropic.Anthropic()

def recount(path):
    with open(path, "rb") as pdf_file:
        pdf_base64 = base64.standard_b64encode(pdf_file.read()).decode("utf-8")
    response = client.messages.count_tokens(
        model="claude-fable-5-2",
        messages=[
            {
                "role": "user",
                "content": [
                    {
                        "type": "document",
                        "source": {
                            "type": "base64",
                            "media_type": "application/pdf",
                            "data": pdf_base64,
                        },
                    },
                    {"type": "text", "text": "Please summarize this document."},
                ],
            }
        ],
    )
    return response.json()
```

Replace each stored value with the new `input_tokens` figure.

*Scope of the new table.* Claude Fable 5.2 shares its tokenizer with Claude Mythos 5.2, Claude Fable 5.1, Claude Mythos 5.1, Claude Fable 5 and Claude Mythos 5. A prompt counts the same on all six, so one refreshed column describes prompt size for the whole group, and usage and billing on each of them follow that tokenizer's counts.